**Aren't `/pay-the-bills` and `ap-processor` in Claude's Small Business plugin basically the same thing?**

They overlap, but one contains the other. `ap-processor` by itself pulls bills from your inbox or uploads, codes them to the right account and lines up who to pay. Its tools are Expensify, Gmail, Intuit QuickBooks, NetSuite, Notion, Ramp, Xero and Zoho Books. `/pay-the-bills` is the bigger job in the Small Business plugin: it codes your bills, checks that you have the cash and lines up the payment run for your OK. To do that it runs three skills, `ap-processor`, `cash-flow-snapshot` and `month-end-prep`, asking for your decision between steps. Choose `/pay-the-bills` when you want the cash check included.